# Setting up cross-app mode in the Claude for Microsoft 365 add-ins

Cross-app mode lets Claude read from one Microsoft 365 app and edit in another. These steps turn it on.

**1. Confirm the plan and the sign-in method.** A paid Claude plan is required: Pro, Max, Team or Enterprise. You also have to sign in directly with your Claude account. Connections through Amazon Bedrock, Google Cloud Vertex AI, Microsoft Foundry or an LLM gateway do not support working across apps.

**2. Install the four add-ins.** Get Claude for Excel, Claude for PowerPoint, Claude for Word and Claude for Outlook from Microsoft AppSource.

**3. Activate each add-in once.** Open every app and activate its add-in at least one time before you try a cross-app task.

**4. Turn on the setting.** In each add-in, open Settings and enable "Let Claude work across files". The starting position depends on the plan:

| Plan | Default |
|---|---|
| Pro | On |
| Max | On |
| Team | Off |
| Enterprise | Off |

The toggle is per-device, so enable it in every host app that you want to coordinate from.

**5. Check the sidebar.** With the mode enabled, connected-app indicators appear in the sidebar when other Excel, PowerPoint, Word or Outlook sessions are linked. For example, with the setting on in Excel and PowerPoint and both sessions linked, the sidebar shows the connection.